One GitHub token, entered once, seemed like enough to the developer of a drone-photography portfolio site. The agent's job is to update gallery captions in the site's repository and propose the change for review.

Claude Managed Agents expects credentials in two places for that job, because two separate pieces reach GitHub. The first is the `github_repository` mount, which gives the agent the repo's files and takes its own `authorization_token`. The second is the GitHub MCP server, needed because the mount is filesystem-only and pull requests are opened with the server's `create_pull_request` tool. Its credential goes into a vault, the platform's credential store, through `vaults.credentials.create()`; the vault may be an existing one or a new one from `vaults.create()`.

Both are collected at session setup, after the agent config is settled. Before the first run, the developer confirms that the mount and the server each have theirs.